**Picking which workspace gets retention**

Consider a Claude API organization on legacy zero data retention (Legacy ZDR) with workspaces A and B. It wants Claude Fable 5.1, a Covered Model that requires retention, in A. After the change, A's requests to any model are retained, not just those to Claude Fable 5.1, while B stays on Legacy ZDR. If A is the default workspace, requests from people who signed in without choosing a workspace can be covered as well; picking a different workspace avoids that. The change in question is enabling 30-day retention for the workspace.